Picture three colleagues on one Google Cloud project that uses Claude Models on Google Cloud (Anthropic managed), each holding a different predefined IAM role. The read-only colleague with `roles/claude.viewer` can't get into the Claude Console. Neither can the one with `roles/claude.user`, even though that role can send messages. Entry is controlled by Google Cloud IAM, and of the three predefined roles the one that grants it is `roles/claude.admin` on the project, so only the third colleague gets in.